After a safety classifier declines a request, some applications tell the model what happened and keep the conversation going. Claude Opus 5.6 might respond by saying that the refusal seems to be a mistake. How the application phrases the refusal matters here: the wording suggested in Anthropic's documentation cuts down on these comments. The behavior is known as a disputed refusal.